Three people work on a real-estate listing chatbot that runs on the Claude API, and each wants something different about its slow replies. One has a single question about streaming. Another would like a list of options to discuss. The third hopes to leave a search for improvements running overnight.

All three can use `/claude-api latency-optimize`, the claude-api skill's workflow for shortening the time per completed task. Answering one question, trying one idea, listing options, linking to the right page and running an unattended search are each intended uses. Each person writes the wish after the subcommand, and the form of the answer follows from it. The work is fitted to how the chatbot project already tests and measures things. For the overnight search, billed runs still need a yes or a named budget that covers them.